**Comparison: clock errors and calendar errors in Claude for Manufacturing**

The `time-config.md` file in the Claude for Manufacturing onboarding skill describes two families of time mistakes. They damage different skills in different ways.

| | Misaligned clocks | Wrong shift or day definitions |
|---|---|---|
| Skill named as exposed | `root-cause-capa` | `daily-production-report` |
| What the skill does | Aligns sensor, inspection, production and maintenance data onto one timeline around an event | Computes availability against planned production time |
| Failure the file warns of | A spurious correlation, confidently presented, that closes an investigation on the wrong cause | A wrong shift boundary makes every OEE figure wrong |

OEE stands for overall equipment effectiveness. According to the file, everyone in operations knows this number by heart, which is why one wrong value destroys trust in the whole daily report.

The definitional side can go wrong in more than one way. A shift running past midnight can be assigned to the day it began or the day it finished. Plants use both conventions and neither is universal. Choosing incorrectly puts a full shift of output on the wrong day, so the day looks bad and the next one looks good.

Planned production time is a second trap. It equals scheduled shift hours less whatever the plant leaves out, such as breaks, planned maintenance windows or scheduled changeovers. Because it serves as the denominator of OEE availability, how it is defined settles whether a given availability figure reflects a maintenance problem or is merely an artifact of the definition.